For writing and changing tickets, Zendesk MCP Bridge gives Claude users three capabilities, each described with a qualifier. Replies and internal notes are drafted for approval. Ticket updates are controlled updates. Bulk maintenance can be previewed before it is applied. The plugin appears in the Claude marketplace and does this work through the user's existing Zendesk account and permissions.